**Absorbing the cost of some customer traffic**

Some of a linked customer's Claude API calls may be ones you'd rather cover yourself, and Linked billing (beta) lets you choose the payer request by request. There are two ways to put a call on your own bill: send no `billing_policy` at all, or set `bill_to` inside it to `"self"`. In both cases the customer's user profile ID still travels in the `anthropic-user-profile-id` header. An organization that Anthropic restricts to billing its customers has neither option, and the API answers such calls with `linked_billing_required`.